Handling written only for the `schema_enforcement_failed` stop reason won't catch a schema mismatch on every platform. On one of them, Claude Sonnet 5.6 mismatches in strict tool use or structured outputs surface as errors. That same platform lets Claude Sonnet 5.5 use the `computer_20251124` tool, a tool that draws a 400 error from Claude Sonnet 5.6. The platform in both cases is Amazon Bedrock, and its users should plan for both differences when they upgrade.